**Postmortem: the retry that worked only once (Claude Sonnet 5.6, Python SDK)**

*Background.* Claude Sonnet 5.6 has preserved thinking. Each thinking block is tied to its prefix (`system`, `tools` and all earlier messages), and the Claude API's prefix check compares that prefix whenever the block is sent back.

*Trigger.* A deploy reworded a tool description for a booking assistant. Open conversations began returning 400 errors, which is what Claude Sonnet 5.6 does on a failed check when no behavior is chosen.

*First fix.* We caught the error and retried once, where `history` holds the conversation and `tools` the edited list:

```python
response = client.beta.messages.create(
    model="claude-sonnet-5-6",
    max_tokens=16000,
    thinking={
        "type": "adaptive",
        "block_binding": {"prefix_mismatch_behavior": "drop_block"},
    },
    tools=tools,
    messages=history,
    betas=["thinking-binding-controls-2026-08-01"],
)
print(len(response.input_transformations or []))
```

The beta header makes the setting available and adds the `input_transformations` array counted on the last line. With `"drop_block"`, the API removed the invalid blocks and the retry succeeded. The other value, `"error"`, would have produced a 400 naming the first invalid block.

*Why errors returned.* The user's next message went through the normal code path, without the setting. `prefix_mismatch_behavior` governs only the request that carries it. The old blocks were still in `history` and the description was still different, so they were still invalid, and they stay invalid on any request that sends them while the edit remains.

*Second fix.* A conversation that has hit the 400 error is now flagged, and all its later requests send `"drop_block"`. Unflagged conversations don't send it, since applying it everywhere would hide errors.

*Cost note.* Dropped blocks aren't billed, yet dropping them can still cost more. Tool lists are now built once per conversation so that new conversations don't need the setting.